**We deleted a Slack channel, made it again, and now Claude Tag can't get into our AWS role from there. I thought the channel's identity was permanent?**

It isn't permanent. Each Claude Tag token has a subject that ends in an agent ID, the ID of Claude's identity in one Slack channel. That ID changes when a channel is deleted and recreated. If the IAM role's trust policy pins exact subjects with `StringEquals` on `identity.anthropic.com/agents:sub`, it still lists the old subject and needs the new one.

The ID can also change when a channel is shared with another workspace in your Enterprise Grid, or stops being shared. Whenever it changes, update the policy. You can copy the current subject from the channel's **Advanced** tab if it shows one.